**Rollout checklist: adding a "fast" toggle to a multi-platform Claude application**

An application that reaches Claude through several platforms cannot implement fast mode (up to 2.5x higher output tokens per second, at premium pricing) as one global flag. Check these items before shipping the toggle.

**1. Key the toggle on model, platform and API together.** Fast mode exists on select models, and whether it is available, in research preview or absent depends on all three. Claude Opus 5.5, for instance, has it on the Claude API but is not listed for it on Claude Models on Google Cloud (Google managed).

**2. Implement three activation paths.**

| Route | What the toggle does |
| --- | --- |
| Messages API outside Microsoft Foundry | Sets `speed: "fast"` on the request |
| Managed Agents | Sets `speed: "fast"` on the agent's model object |
| Microsoft Foundry | Sends the request to a deployment of the fast mode model and omits `speed` |

**3. Point Foundry traffic at the fast mode models.** On Foundry the deployment sets the speed, and fast mode has model IDs of its own with a `-fast` ending. Claude Fable 5.2 uses `claude-fable-5-2-fast`.

**4. Record which Foundry hosting is in use.** Both options offer fast mode through the Messages API, for different models. Microsoft Foundry (hosted on Anthropic) covers Claude Fable 5.2 and Claude Mythos 5.2. Microsoft Foundry (hosted on Azure) covers Claude Opus 5.5.

**5. Hide the toggle for unsupported models.** A `speed: "fast"` request to a model without fast mode support returns an error. Claude Opus 4.6 is an exception: with the `fast-mode-2026-02-01` beta header, the request succeeds at standard speed, except on Claude Models on Google Cloud (Anthropic managed), where it returns a `400` error.